Sometimes the fault in a Claude eval lies in the question or its reference answer, and an LLM auditor that inspects each case separately can name it. A reference that seems incorrect, partial or debatable is marked `gold_suspect`. Where a well-read model could skip the intended work and still respond, the mark is `answerable_from_memory`. Room for two careful experts to differ on the right answer earns `ambiguous`. Any remaining problem that would distort the case's result goes under `other`.